**Q: Odd one. I cleared OAuth in the MCP Inspector, Revoke tokens on clear was on, and it told me the token was cleared but not revoked. Is that a bug?**

It can be intended behavior. The MCP Inspector revokes a grant only where the revocation endpoint can be shown to belong to the issuer, the authorization server that minted it. When a token is bound to a different issuer, the Inspector clears it without revoking it and reports this, rather than sending the token to a server that never issued it.

In that case the stored token is gone from the Inspector, but no revocation took place. In the TUI, the **Auth** tab (key `a`) shows a token's issuer among its decoded, unverified claims, which you can check before clearing.